**`store.max_connections` in the Claude apps gateway**

`max_connections`, an optional field in the `store` block of `gateway.yaml`, sets the size of the Postgres connection pool for each replica of the Claude apps gateway. The default is `5`. When spend limits are enabled, the gateway performs a few database operations for every inference request. For a dedicated database under load, raise the value, but stay within what the gateway's "Size the connection pool" guidance allows.

```yaml
store:
  postgres_url: ${POSTGRES_URL}
  max_connections: 5   # default, per replica
```